`--ide` is a Claude Code CLI flag that connects to an IDE (integrated development environment) automatically when Claude Code starts. The connection has one condition: exactly one valid IDE must be available at startup. The flag is written with no value after it:

```bash
claude --ide
```

Having several valid IDEs available, or none, does not meet that condition.